The same session event can reach a Claude Managed Agents (beta) client twice, once in the history and once live. This is the price of the safe ordering, in which the stream is opened first and the history is listed second so that no event falls between them. To keep the overlap from being handled twice, the TypeScript reference custom tool loop routes both feeds into one function, `track`, which drops events lacking an `id` and IDs found in its `seen` set.

```typescript
// sessions is the client's beta.sessions resource
stream = await sessions.events.stream(session.id);
for await (const event of sessions.events.list(session.id)) track(event);
for await (const event of stream) track(event);
```